**Q: My understanding is that `apply_change` is the only tool on the commerce-agents merchant MCP server that prompts for approval. Correct?**

Not quite: two tools are set to `always_ask`, the Managed Agents platform's approval prompt. In the merchant-mcp-server of anthropics/commerce-agents, `apply_change` is the live write. It requires change provenance (the record that `get_pending_changes` leaves), re-checks guardrails, and is `always_ask`. The second is `save_memory`, a write that is validated and filtered and also set to `always_ask`. A third write tool, `discard_change`, needs change provenance, but the server's tool table does not mark it `always_ask`. These three are separate from the five `stage_` tools, which are staged writes.